Rockhopper MCP gathers the discussion about a file in one place. Working through an AI assistant, users can read comment threads, reply to them and resolve them, which Rockhopper presents as an alternative to hunting through email and chat. Its listing in the Claude marketplace shows four comment tools: `add_comment`, `get_file_comments`, `reply_to_comment` and `resolve_comment`.